The Zoom Meeting SDK for Linux has four prerequisites in the Linux guide of the Zoom plugin for Claude:

- a Zoom app with Meeting SDK credentials (Client ID and Secret)
- Docker, which is recommended, or a Linux environment (Ubuntu 22+, CentOS 8/9)
- a C++ development toolchain of cmake, gcc and g++
- GLib 2.0, libcurl and pthread

For help with authentication, the guide refers readers to the zoom-oauth skill, which covers JWT token generation.